"Import from project" is one of the ways to create a classic project in Claude Cowork. Selecting it shows a "Search projects in Chat…" field, which lists recent projects in a drop-down and can also search all of the user's projects. The user picks one existing Claude chat project, since bulk upload is not supported, then names the new Cowork project and chooses where to save it on the computer. Clicking "Create" transfers the chat project's files and instructions and creates the new Cowork project.